A deal lawyer has followed a data protection clause through several amendments and now worries about how it fits with the rest of the contract, especially the limit on liability. In the commercial-legal plugin of Anthropic's claude-for-legal repository, the amendment-history skill's Mode 2 traces a single provision, and its output includes a "Watch items" part for flags, inconsistencies and open questions, with section references. The skill lists three common items for Claude to check. One is whether the provision is subject to the liability cap or carved out of it. Another is whether its section number shifted across amendments. The third is whether the amendment language conflicts with another provision. The deal lawyer's question about the cap is thus among the common checks that accompany the traced clause.